A quality engineer attached the usual inspection terms to a request for pricing. One vendor replied with prices and never mentioned the terms. She asks the buyer whether silence counts as agreement.

It does not, under the supplier-bid contract in Anthropic's claude-for-manufacturing plugin. The contract says a bid that said nothing about the quality clauses has not accepted them, so the bid is recorded this way:

```yaml
quality_clause_acceptance: not_stated
```

In the comparison produced by the `supplier-quote-request` skill, that value is shown as "not stated" and never as accepted. If the skill makes a recommendation that relies on it, the recommendation says so. The contract's worked example has such a case: Example Metalworks wrote only "Certs available on request," which was kept under `exceptions`, while "quality clause acceptance" went into the bid's `fields_missing` list.